The `eager_input_streaming` field on a Claude API tool definition is optional. Leaving it out gives the tool standard buffered streaming, in which the API buffers and validates each parameter value before streaming it back. A large parameter therefore produces nothing on the client until Claude has finished generating it. One exception exists: a request that sends the `fine-grained-tool-streaming-2025-05-14` beta header gets fine-grained (unbuffered) streaming for tools that omit the field.